**Q: Which ID goes in `tool_use_id`, the `toolu_` one or the `srvtoolu_` one?**

First week with the Claude API. Claude's container code asked for my `query_database` tool, and two IDs appear in the block.

**A:** Use the `id` of the `tool_use` block itself, the `toolu_` value. With programmatic tool calling (Claude calling your tools from code, which needs `code_execution_20260120` or later), you reply with a `user` message holding a `tool_result`:

```json
{
  "role": "user",
  "content": [
    {
      "type": "tool_result",
      "tool_use_id": "toolu_abc123",
      "content": "[{\"customer_id\": \"C1\", \"revenue\": 45000, \"orders\": 23}]"
    }
  ]
}
```

The `content`, here a JSON-encoded string, is passed to the running code. It must be a string or `text` blocks, and the message may contain only `tool_result` blocks. Also send the paused response's `container` ID and the same `tools` array.